An open-source documentation generator lets each company that installs it type a model nickname into a settings file. One installer writes `mythos`, another writes `mythos 5.2`, and the maintainer has to decide what the tool sends to the Claude API in each case.

Both nicknames refer to Claude Mythos 5.2, model ID `claude-mythos-5-2`. That model is available to verified organizations only, so the nickname alone does not settle the choice. An organization that is verified uses `claude-mythos-5-2`, and every other organization uses Claude Fable 5.2, `claude-fable-5-2`, instead. The tool therefore needs a second setting that records whether the installing organization is verified. In plain Python:

```python
def resolve_mythos(org_is_verified: bool) -> str:
    if org_is_verified:
        return "claude-mythos-5-2"
    return "claude-fable-5-2"
```